The email address of a Claude account is how a Linked billing app (Claude Platform OAuth, beta) identifies a test user, a person allowed to link before launch. What you enter must match the account's address exactly, with one allowance: letter case is ignored. A plus suffix does count as a difference, so `name+test@example.com` and `name@example.com` are two separate addresses.